The `model` parameter in a Claude API `count_tokens` request determines which model the count applies to. Token counts are model-specific, so this parameter should hold the same model ID that the later inference request will use. An application that runs inference on `claude-opus-5-6` counts with that ID too, as in this call with the Anthropic Python SDK:

```python
from anthropic import Anthropic

client = Anthropic()
resp = client.messages.count_tokens(
    model="claude-opus-5-6",
    messages=[{"role": "user", "content": "Hello"}],
)
```